Rolling back to last month's release, a developer at a language-learning app opens the old configuration to see how long idle sessions keep their files. The line isn't there. She needs the usual number so she can put it back after temporarily setting it to zero.

In self-hosted Claude Managed Agents, this value is `CMA_SANDBOX_WORKSPACE_KEEP` in `.env` or `dispatcher.retentionDays` in each sandbox values file. During a rollback, the old release's files can lack it or hold an older value. She reads it in the newer release's `.env`, or runs this for each release of the sandbox chart:

```
helm get values <release> --namespace <namespace>
```

If what she reads is a temporary `0`, such as one set for a pause, a rollback, or a restore, she notes the value from before that. If she can't find the value, she notes `0`, unless she's sure that nobody set one.